# How to install Claude Code on native Windows and sign in

Check your account first. Claude Code needs a Pro, Max, Ultra, Team, Enterprise, or Console account, and the free claude.ai plan does not include it. A third-party API provider like Amazon Bedrock, Google Cloud's Agent Platform, or Microsoft Foundry also works.

1. Open PowerShell or CMD. You do not need to run it as Administrator. A prompt that reads `PS C:\Users\YourName>` is PowerShell, and `C:\Users\YourName>` without the `PS` is CMD. The only thing this changes is which install command you run.

2. In PowerShell, run:

```powershell
irm https://claude.ai/install.ps1 | iex
```

In CMD, run this instead:

```batch
curl -fsSL https://claude.ai/install.cmd -o install.cmd && install.cmd && del install.cmd
```

3. Decide whether to install Git for Windows. It is optional, but it supplies Git Bash, which the Bash tool and the Monitor tool in Claude Code both need. If you skip it, Claude Code runs shell commands through its PowerShell tool.

4. Open a new terminal window and confirm the result:

```bash
claude --version
```

A working installation answers with a version number such as `2.1.211 (Claude Code)`. If Windows says `claude` is `not recognized`, verify your PATH.

5. Run `claude` and follow the browser prompts to log in. There is one shortcut: when the `ANTHROPIC_API_KEY` environment variable is set, Claude Code asks whether to use that key, and approving it skips the login prompt.